An engineer at a market research firm has a helper function that catches declined Claude API requests and resends them to the next model on a list. She plans to reuse it for a report generator whose requests have Resumable Messages turned on.

The helper is the wrong tool there. Its pattern is the plain manual retry: check for `stop_reason: "refusal"`, then send the same request to another model, for instance `claude-sonnet-5-5` after `claude-haiku-5-5`. When the refused request turns on Resumable Messages, a separate procedure, named "Refusals and fallback with Resumable Messages", takes the place of that loop.

Her first question for any refused request is thus whether it enabled Resumable Messages. If it did, she follows the dedicated procedure. If it did not, her existing loop remains the approach to use.